The new version of Claude projects, a public beta on Team and Enterprise plans, isn't available to every organization. Those excluded include organizations that have enabled HIPAA, use zero data retention (ZDR), including ZDR for Claude Code, use customer-managed encryption keys (CMEK), or have some custom data retention settings. Organizations that use Claude through a third-party provider, such as Amazon Bedrock, can't use it either.